**Where to put server templates in a chat app**

Lena, a product designer, has watched users keep a text file of long instructions and paste from it into her company's AI chat app every morning. The app's connected servers already supply such templates, but the interface gives no way to reach them.

These templates are prompts in the Model Context Protocol (MCP), and a user has to invoke them explicitly. Applications typically surface MCP prompts in one of four ways. With slash commands, typing "/" shows the available prompts, such as /plan-vacation. A command palette makes them searchable. Dedicated buttons suit prompts that are used frequently. Context menus suggest prompts that are relevant.

MCP version 2026-07-28 describes these as typical patterns and leaves the interface design to the implementer. Lena might give the daily "Summarize my meetings" prompt its own button and put the rest behind "/".